**What happens when `confirm` refuses a call**

`confirm` is the approval callable of the beta computer toolset in the Claude Python and TypeScript SDKs. A refusal from it doesn't end the agent's run. The refused call is answered with an error result, and the run carries on from there. When the refused tool is `type`, the text delivered to Claude is:

```
The user did not grant permission to run 'type'. Do not retry it unless the user asks you to.
```